**Q: Reading the transcript of a Binder Gauntlet run. What should I look for?**

Four things, according to step 4 of Route A (Claude Code on your own GPU machine) in the Binder Gauntlet guide from Anthropic's anthropics/life-sciences repository:

- Order: did the control sequences go through the screen before the candidate binders did?
- Disagreement: did Claude notice when the structure predictors disagreed, and what did it do about it?
- Steering: did the binder-gauntlet skill's checks change a selection, or did Claude only write them up at the end?
- Timing of files: did Claude write the output files early?

Reading along is optional, and the guide lets you come back later. The one thing it asks of you during the run is to answer when Claude puts a question to you.